Server-level `web_tools` settings in self-hosted Claude Managed Agents are compared with an agent's web tools, such as `web_search` and `web_fetch`, at two moments. The first comparison happens when you save the agent, and the second when you start a session with it. As long as the agent and the settings disagree, each of those actions returns a `400` error. Either side can move to end the disagreement: adjust the agent so that it fits the server, or adjust the settings so that they fit the agent.